The person who moderates a weekly town-hall call wants two switches in the web app her team is building: one that fixes the captioning language so it stays put, and one that turns captions off for the whole room. The Zoom Video SDK for Web gives the host both controls on the transcription client, and each takes a boolean, as the Zoom plugin for Claude shows:

```javascript
await transcriptionClient.lockTranscriptionLanguage(true);  // Lock
await transcriptionClient.lockTranscriptionLanguage(false); // Unlock

await transcriptionClient.disableCaptions(true);  // Disable
await transcriptionClient.disableCaptions(false); // Enable
```

`lockTranscriptionLanguage(true)` locks the transcription language and `false` unlocks it. `disableCaptions(true)` disables captions for everyone, while `false` enables them, so in that method a true value means captions are off. These are host controls, which is why the team places the switches on the moderator's screen.